**Why one kind of Zoom bot needs join retries**

Owner presence is the reason one type of Zoom bot has to retry joining: the owner must be present before it can get in. The Zoom plugin's comparison, in Anthropic's knowledge-work-plugins repository, applies this to the Meeting SDK bot, whose credentials are a JWT and an OBF token. Where a bot is started by a REST API trigger and a webhook and depends on no participant, the comparison treats that retry logic as not applicable, and this describes the RTMS (Real-Time Media Streams) bot.